**Q: My outlines have a very particular structure that I've refined over two years, and honestly I'd struggle to put it into words. Will I have to explain it when I set up Anthropic's law-student plugin?**

Upload one instead. The cold-start-interview skill of the law-student plugin, in the claude-for-legal repository, follows what it calls a "templates-first" approach. If you provide an existing outline, the skill has Claude read it and match your format, so you are not asked to describe the format yourself. The interview's opening states it this way: "if you upload an existing outline, I read it and match your format rather than asking you to describe it." The outline also counts toward the ten to twenty documents that the interview aims to collect.